On the bus to campus, Aisha asked Claude on her phone to draw how supply and demand curves shift. No clickable chart arrived. Her roommate had shown her one on a laptop the night before, so Aisha wondered whether she was on the wrong plan.

The device is the cause, and the plan is not. Inline visuals, the diagrams, charts and interactive tools that Claude draws within a chat answer, work on claude.ai on the web and in the Claude desktop apps. They are not on mobile yet. While the feature is in beta, it is available on all plans, so upgrading is unnecessary.

Once Aisha reaches the library, she can open claude.ai on the web or launch the desktop app and ask again. Claude decides when a visual helps, and adding "show me" or "draw this" requests one explicitly.